A C# developer at a grocery chain adds an extra step after every upload of the shelf-planning add-on for Claude: a call that switches staff to the new build. A colleague asks whether that step does anything useful.

By default it is unnecessary. In the Plugins API for Claude Enterprise organizations, `served_version_pinned` is `false` by default, which means the served version (the one members get) normally follows the newest version. The field is `ServedVersionPinned` in the C# and Go SDKs and `servedVersionPinned` in the Java and PHP SDKs.

The extra call also has a lasting effect. Choosing a version with `POST /v1/organizations/plugins/{plugin_id}` pins an organization-owned plugin, and a pinned plugin cannot be unpinned. Later API uploads are then stored but not served until someone chooses them. On an unpinned plugin, a version saved in claude.ai or synchronized from Git might still wait for a content scan when scanning is on.